Among the criteria for Claude-based support ticket routing, bias mitigation deals with fairness across customer demographics. It is put into practice through regular audits of routing decisions that look for potential biases. The benchmark is consistent routing accuracy for all customer groups, with results staying within 2–3 percent of one another.